A language tutoring service sends a very large volume of chat requests through the Claude API every day. Its engineers have finished testing Claude Opus 5.6 and are tempted to change one configuration value at midnight so that every learner lands on the new model at once.

For heavy traffic on the Claude API, the Claude Opus 5.6 migration guidance is to move gradually. The tutoring team can route part of its requests to `claude-opus-5-6`, leave the rest on the current model, and shift more over in stages. How the stages are sized is the team's own routing decision.

This advice is the same for every starting model, from Claude Opus 5.5 back through earlier Opus models and Claude Sonnet 5 or later. A related step matters during a staged rollout: keep sending the full history when a conversation changes models.